**Q: Which lessons in Claude Academy's MCP intro course cover the server side?**

Look at the part titled "Hands-on with MCP servers" in the Claude Academy course "Introduction to Model Context Protocol" (MCP). It contains two lessons:

- "Defining tools with MCP"
- "The server inspector"

They appear in that order, so the lesson on defining tools comes before the lesson on the inspector. This part is the second of the course's four parts. It follows the Introduction, whose lessons are "Introducing MCP" and "MCP clients", and it precedes "Connecting with MCP clients". If tool definitions or the server inspector are what you came for, these two lessons are the ones to open.